**Q: My old Text Completions prompt starts with a few instructions before the first human turn, then goes back and forth. Where does each piece go in `client.messages.create()` with the `anthropic` Python SDK 1.x?**

Split the string at its markers. Instruction text that came before the first `HUMAN_PROMPT` moves to `system=`. Each `HUMAN_PROMPT` turn becomes a `user` message and each `AI_PROMPT` turn becomes an `assistant` message, in the same alternating order. A single `f"{HUMAN_PROMPT} ...{AI_PROMPT}"` prompt becomes one `user` message.

```python
# Before
prompt = f"Answer briefly.{HUMAN_PROMPT} Name a planet.{AI_PROMPT} Mars.{HUMAN_PROMPT} Another?{AI_PROMPT}"

# After
message = client.messages.create(
    model="claude-opus-5-6",
    max_tokens=256,
    system="Answer briefly.",
    messages=[
        {"role": "user", "content": "Name a planet."},
        {"role": "assistant", "content": "Mars."},
        {"role": "user", "content": "Another?"},
    ],
)
```

Both constants are removed in 1.x, so delete their import as well.